A Kubernetes administrator deployed Claude apps gateway on Amazon EKS last week. Today she searches CloudWatch for the gateway's record of recent activity and finds nothing, although developers have been using Claude Code through it the whole time.

This is the default behavior on EKS. The gateway writes its audit events and operational logs to stderr, and EKS doesn't send pod logs to CloudWatch on its own. Until something collects them, the gateway's audit trail is lost. She has two ways to close the gap:

- Install the Amazon CloudWatch Observability add-on, with container log capture enabled.
- Run a Fluent Bit DaemonSet.

Either one gets the gateway's logs into CloudWatch. The ECS Fargate version of the example AWS deployment works differently: there the `awslogs` driver delivers the same output to the `/ecs/claude-gateway` log group.